The head of litigation at an insurer has inherited a matter log from a predecessor who entered things in a hurry. She suspects some dangerous cases have no law firm on them and that some entries are half filled in.

Two anomaly rules of `/portfolio-status`, a skill in the litigation-legal plugin from Anthropic's claude-for-legal repository, test for these gaps. The high-risk uncovered rule reads:

```
risk in [high, critical] and outside_counsel.firm == null
```

Matters that meet it are listed in the rollup as "High/critical risk without outside counsel".

The missing-fields rule fires when any required field is null. Five fields are required: `risk`, `materiality`, `status`, `opened` and `conflicts.status`. The rollup reports each gap as slug → field, pairing the matter's short identifier with the empty field, so she can open `_log.yaml` and fill in what is absent.